A physician who does research on the side has never learned a database query language. She would like to explore genetic patterns across a very large population, and she also worries that a beginner's mistake could alter shared research data.

Both concerns are addressed in the last line of the Claude marketplace description of the Helix GenoSphere plugin: "A read-only window into population-scale genomics, no SQL required." Read-only means that the plugin is for looking at the data and does not write to it. SQL is the database query language that she lacks, and the listing says she does not need it.

The scale comes from Helix GenoSphere™, which the listing puts at more than 500,000 exome-sequenced participants with linked longitudinal electronic health record data. After choosing "Add to Claude" on the listing, she can query carrier counts, pathogenic variants and patient counts directly in Claude.